**Reclassification before showing or extending Claude's output**

The promptable or non-promptable classification on Claude Platform must be redone ahead of two changes involving results. One is showing Claude's output in a place where you used to show only your own data. The other is letting people edit or extend a result by prompting. Promptable means your customers give open-ended instructions and get open-ended output, while non-promptable means your product reliably limits one or both.